Onboarding a new teammate is a better comparison than configuring software, according to one HubSpot manager, because Claude's outputs become more useful as it is given more context. In practice that means time spent early on connecting tools, finding pre-built skills that apply, adjusting settings to the workflow and writing a thorough personal context file. Jon Blackwell of HubSpot's Business Systems team offered this as advice to anyone starting with Claude Cowork, urging them not to skip the setup stage.